**How to write a content-rich debugging prompt for Claude Code**

Anthropic's guide "Scaling agentic coding across your organization" includes, in its appendix, a "content-rich prompt example": a debugging request in which a short task is surrounded by supporting evidence. To follow its pattern:

1. **State the task in one line.** The guide's version is:

```
claude-code --task "Debug authentication failure in user dashboard - getting 500 errors on login attempts"
```

2. **Describe the environment with versions.** The example names macOS Sonoma 14.2.1, Node.js v18.17.1, npm 9.8.1, Express.js v4.18.2 and PostgreSQL 15.3. It adds key dependencies with their ranges: `jsonwebtoken: ^9.0.2`, `bcryptjs: ^2.4.3`, `pg: ^8.11.3` and `express-rate-limit: ^6.10.0`.

3. **Include errors from each layer.** The example pastes the complete server stack trace, the database connection errors found in the logs, and the error shown in the browser console.

4. **Number the reproduction steps.** The example begins with `npm run dev`, goes to `http://localhost:3000/dashboard`, enters test credentials, clicks "Sign In" and ends by observing the 500 error in the browser's network tab.

5. **Contrast expected and actual behavior.** The user should log in, receive a JWT token and be redirected to `/dashboard` with status 200. Instead, the attempt returns status 500 with "Authentication failed", and the user stays on the login page.

6. **Fill in the remaining parts.** The example also covers relevant code files, visual context, additional context, and a list of what has already been tried.